# Troubleshooting: Claude Code self-hosted runners after version 2.1.330

These entries cover behavior that Claude Code 2.1.330 (November 20, 2026) introduced or changed on self-hosted runners.

**Symptom: two `spawn-runner` hooks run at the same time and interfere with each other.**
Release 2.1.330 changed `spawn-runner` hooks so that a new one starts while earlier ones are still running. The ceiling is `--hook-concurrency`, counted per orchestrator, and it defaults to 4. A hook that can't run beside another copy needs the value set to 1.

**Symptom: a session failed to start and no other runner was tried.**
Look at the exit status of the checkout hook. The release made status 108 a stop signal: when a checkout hook exits with 108, the session's start ends immediately and other runners are not attempted. If you didn't want that outcome, find out why the hook returned 108.

**Symptom: a transcript shows a Bash command but no file diff.**
This is expected. Version 2.1.330 changed Bash commands on the runner to leave out the diff when nothing needs it. Set `bashEditDiffEnabled` to true in managed settings and every diff is produced.

**Symptom: Claude should begin in one folder of the repository.**
Use `--start-dir`, or its environment variable `SELF_HOSTED_RUNNER_START_DIR`, both added in 2.1.330. Claude then begins its work in the folder of the repository that you name.

**Symptom: `--start-dir` is set, but settings and hooks haven't changed.**
The option moves only the place where Claude starts working. Settings and hooks load exactly as they would if you had not passed it.